A museum's communications officer has two questions for the monthly board update: how many new visitors came to the website, and how often the site showed up in Google results. The Windsor.ai for Organic Traffic plugin for Claude answers these with two different skills. The `google-analytics-4` skill analyzes Google Analytics 4 (GA4) website or app data through Windsor.ai, such as sessions, users, new users, engagement and conversions/key events, so it fits the question about new visitors. The `google-search-console` skill analyzes a site's organic Google Search performance, such as clicks, impressions, CTR (click-through rate) and average position, so impressions there answer the second question. Each skill's description says to use it when the user asks about that kind of data, so she asks Claude about new users first and impressions second.